Seeing which external services an admin has connected for a Slack channel takes one click for someone who is signed in to their Claude organization. These services are called the channel's connections in Claude Tag, the Team and Enterprise product that brings Claude into Slack. The person finds any reply from Claude in that channel, looks at its footer, and selects **Configure**. Org-shared channels are the exception, as Claude's replies there carry no such link.